**Does signing up for Anthropic managed Claude through Google Cloud reuse our current Anthropic org?**

No. Setting up Claude Models on Google Cloud (Anthropic managed), which is the Claude API run by Anthropic and accessed through Google Cloud, creates a new Anthropic organization for your Google Cloud project.

That new organization stands apart from every Anthropic organization your company has today. The rule covers a Claude Enterprise organization too: having one doesn't change the outcome, and you still end up with a separate organization for the project. When you finish setup and click **Open Claude Console** in the Google Cloud console, the organization you're signed in to is the new one. Moving over from an existing Anthropic organization is handled as its own process, distinct from account setup.